**Typing "workflow" in my Claude Code prompt used to kick off a dynamic workflow, and now nothing happens. Was the feature dropped?**

The feature remains, but its trigger keyword changed. Claude Code 2.1.160, released June 2, 2026, renamed the dynamic-workflow trigger keyword from `workflow` to `ultracode`. After that release the word "workflow" no longer triggers a run. You have two ways to start one: type `ultracode`, which is highlighted in violet in the prompt input, or ask for a workflow in your own words, which still works. The violet highlight tells you that Claude Code has recognized the keyword.